**Q: I never signed in with the CLI; all I have is an API key. Which of the Claude Platform example snippets will run untouched for me?**

Set `ANTHROPIC_API_KEY` to your Developer API key first. After that, the SDK samples, the CLI samples and the cURL samples that send `x-api-key` all read the key from that variable.

The cURL samples built on CLI sign-in need one edit. They send this header:

```
Authorization: Bearer $(ant auth print-credentials --access-token)
```

Change it to:

```
Authorization: Bearer $ANTHROPIC_API_KEY
```

Check your key's scope too. When the key is scoped to the organization, every Claude API sample, whatever its type, must also name a workspace, which is done with the `anthropic-workspace-id` header.